**Filtering Versus Comparing in the Gadget Flow Plugin**

The Claude marketplace listing for Gadget Flow, a plugin on claude.com that can be added to Claude, says that it finds gadgets and gifts for anyone on any budget, shares top picks and reads the latest from the Gadget Flow blog. It makes two further claims: filtering by category, brand or use case, and comparing top picks side by side. Those two jobs correspond to two skills, which are named capabilities inside the plugin.

| | filter-gadgets | compare-gadgets |
|---|---|---|
| Job | Narrows Gadget Flow products | Sets Gadget Flow products side by side |
| Number of products | No count is given in its description | Two to five |
| Criteria | Budget, price range, category, brand, collection, use case, must-have features, availability or current discount | Price, availability, brand, site score and specifications |
| Example cues | A shopper adds a budget or says "under" a price | Someone asks to compare gadgets, asks "which is better", or asks "X vs Y" |

Price, brand and availability matter to both skills, but in different roles. In filter-gadgets they are conditions that reduce the set of products. In compare-gadgets they are points on which the selected products are set against one another.

Some criteria are named for one skill only. Collection, use case, must-have features and current discount appear among the filtering options. Site score and specifications appear among the points of comparison.